The pre-submission checklist is the second step of Phase 6 in the `build-mcp-server` skill, which is part of Anthropic's `mcp-server-dev` plugin. It is run after a Model Context Protocol (MCP) server has been tested against real Claude and before the server is submitted to the Anthropic Directory. The skill names four things that it covers: the read/write tool split, required annotations, name limits and prompt-injection rules. For the checklist it points to https://claude.com/docs/connectors/building/review-criteria.